**Q: We're about to attach our own encryption key to our Anthropic setup. Is there anything to do first?**

Two things come first. Before attaching a customer-managed encryption key (CMEK), turn on Anthropic's Compliance API, and check that Anthropic has approved your organization for Access Transparency. Access Transparency is the feature that records human views of your covered content by Anthropic personnel and delivers those records through the Compliance API Activity Feed.

Treat both as prerequisites. If the Compliance API is off, or the Access Transparency approval is missing, Anthropic can refuse to attach the key. Having only one of the two in place leaves you open to that refusal, so confirm both before you start the attachment.